# Decision Guide: Which Plugin Endpoint Fits the Job

Several endpoints in Anthropic's organization Plugins API begin with `/v1/organizations/plugins/{plugin_id}`. The cases below separate three of them: one returns a version's files, and two change installation settings, which determine the members an organization-owned Plugin is meant for.

**You need the files of one version.** Use Download Plugin Version Archive at `GET /v1/organizations/plugins/{plugin_id}/versions/{version}/content`. It returns the `.zip` archive for that single version in exactly the form in which it is stored. If the Plugin comes from a member's personal plugin marketplace, the Compliance API activity feed can carry a record of the download.

**You need to give an organization-owned Plugin a setting for an audience.** Use Set Plugin Installation Setting at `POST /v1/organizations/plugins/{plugin_id}/installation_settings/{target}`. The audience can be the organization as a whole or one RBAC Group.

**A setting exists and should be different.** The same `POST` endpoint applies, since it both sets and changes an installation setting.

**A setting exists and should be gone.** Use Remove Plugin Installation Setting at `DELETE /v1/organizations/plugins/{plugin_id}/installation_settings/{target}`. It takes away the organization-owned Plugin's own setting for the whole organization or for one RBAC Group.

Check the full path before sending a `DELETE`. The removal of a setting ends in `/installation_settings/{target}`. The shorter `DELETE /v1/organizations/plugins/{plugin_id}` is a different endpoint, Delete Plugin, which permanently deletes the Plugin and every version it holds.